`bypassPermissions`, the Claude Code mode that disables most permission prompts and safety checks, has to be enabled at launch. You can't enter it from a session you started without it enabled. Enable it with the setting `permissions.defaultMode: "bypassPermissions"` or with a flag:

```bash
claude --permission-mode bypassPermissions
```

The `--dangerously-skip-permissions` flag is equivalent. Reserve the mode for isolated environments such as containers or VMs.